**Q: Suppose a non-lawyer tells the corporate-legal board-minutes skill that no attorney has seen the draft yet. What happens?**

The skill, from Anthropic's claude-for-legal repository, supplies a five-part brief to bring to an attorney:

- **What was decided:** resolutions, votes and who was present.
- **State of the draft:** what it captures and what is still a placeholder.
- **Open questions:** any flagged attendance, quorum or conflict notes.
- **What could go wrong:** misstated resolutions, missing disclosures, quorum defects and privilege leakage in discussion summaries.
- **What to ask:** whether the discussion depth is right for this board's practice, whether exec-session notes are properly segregated, and whether any items need more documentation.

Claude is told to withhold the final adoption-ready minutes until it gets an explicit yes.